**Q: Ever since a teammate edited our settings file, Claude Code greets me with `Unknown hook event "PreSkillShellCommand" was ignored` each time I start it in the terminal. What happened?**

Your Claude Code is older than the hook event in the file. `PreSkillShellCommand`, which runs before a shell command that a skill executes while loading, requires v2.1.332 or later. When the hook is added to a settings file before the update, an earlier version such as v2.1.331 opens each interactive terminal session with that warning dialog.

Updating to v2.1.332 or later is the fix. Until then the hook isn't called, and skills' injected commands run without it.